For research on accounts and contacts, and for recommended or similar contacts and companies, Claude users have a group of six tools. In that group are `find_similar_companies`, `find_similar_contacts`, `get_recommended_contacts`, `conversation_intelligence`, `contact_research` and `account_research`. All six come with the ZoomInfo connector, which is listed in the Claude marketplace.